**I'm getting `Session creation failed` on Claude Code on the web. Yesterday one just hung while provisioning. What's wrong?**

Both symptoms mean the same thing: Claude Code could not allocate a VM for the new cloud session. Three checks cover it:

1. Look at status.claude.com to see whether there is a cloud session incident.
2. Wait a minute and retry, since capacity is provisioned on demand.
3. Confirm that your GitHub connection can reach the repository you selected.

The same steps apply whether you see the `Session creation failed` message or the session stalls at the provisioning stage without starting.